# Five dimensions of Text to SQL quality

Text to SQL is the task of converting a question in natural language into a SQL query. The Claude Cookbook guide "Text to SQL with Claude" (September 23, 2024) assesses such a system along five dimensions using the evaluation toolkit Promptfoo. One query from the guide's Python notebook (Anthropic Python SDK, `MODEL_NAME = "claude-sonnet-5-5"`) makes them concrete. The request was for departments whose highest salary is more than three times the lowest, and the published output shows this SQL running on the first attempt of the pipeline that retries after errors:

```sql
SELECT d.name, MAX(e.salary) / MIN(e.salary) as salary_ratio
FROM departments d JOIN employees e ON d.id = e.department_id
GROUP BY d.id, d.name
HAVING MAX(e.salary) / MIN(e.salary) > 3;
```

*Syntax* asks whether a query is valid and runs without errors. *Query semantics* asks whether tables, joins, aggregations and groupings match the intent, such as the join and the grouping above. *Result correctness* executes the query on a test database and compares the rows with the expected outcome. *Handling complex queries* extends the tests to multi-table joins, subqueries, window functions and complex aggregations. *Model type* compares a Haiku model with a Sonnet model.

A recorded run on two older models showed how results varied. Claude 3.5 Sonnet passed 88.9% with a basic prompt, 94.4% with few-shot examples, and 100% with chain-of-thought reasoning plus few-shot, both with and without RAG (retrieval of relevant schema entries). Claude 3 Haiku passed 83.3%, 77.8%, 88.9% and 88.9% in the same order, so examples alone left it below its basic score. Figures for current models require re-running the evaluation.